**Authenticating an agent that uses both GitHub and Linear over MCP**

An agent in Claude Managed Agents that declares a GitHub MCP server and a Linear MCP server needs two credentials, one for each. No manual refresh code is needed, because MCP credentials auto-refresh, and the server URL determines which credential applies to which server. The credentials live in a vault. Reuse one you already have or make a new one with `vaults.create()`, then register each server's credential through `vaults.credentials.create()`.